**Q: I'm new to Claude Code mods. Claude told me a tool came back with "a hook that checks this result could not hand back its answer." What does that mean?**

That text is one of two messages Claude can get back when Claude Code fails to copy a value to or from a mod's hook that checks an action, for example a `tool.call` hook. The two wordings are:

```
could not be given to a hook that checks it
a hook that checks this result could not hand back its answer
```

To learn whether the action ran, find the matching line in the transcript or debug log. `call refused` means Claude Code refused the action in the hook's place. `result withheld` means the tool's work stays done and Claude read a note in place of the result.